Custom widgets in Claude for iOS, which Claude makes in a chat and which are in beta on the Pro, Max, and Ultra plans, load new data when iOS decides. For a widget that the user looks at often, new data can be expected every 15 to 60 minutes. Updates may take longer at certain times of day, for example at night.